**Nobody is typing when a scheduled agent runs. What tells it to start working?**

I've only used chat-style setups, so I'm unsure how the weekly Field monitor run in Claude Managed Agents gets its request.

**Answer:** The deployment file, which configures the scheduled runs, supplies the task through `initial_events`. This field is a list, and in the Field monitor deployment it contains one event of `type: user.message`:

```yaml
initial_events:
  - type: user.message
    content:
      - type: text
        text: |-
          Run your scan for the past 7 days and write this week's digest.
```

The event's `content` is also a list, holding one `type: text` block with the message wording. The detailed steps for scanning and clustering posts live in the agent definition, `agent.md`, while this message asks for the week's scan and digest.